How much rewriting a move to the Google-operated Claude offering takes depends on how you send requests. With cURL, expect a different URL, different headers, and a different body. SDK users replace the client, and their Messages API calls carry over, except where they depend on unsupported features or name a model older than Claude 4.6. For such a model, `@` goes before the snapshot date where a hyphen used to be: Claude Haiku 4.5 goes from `claude-haiku-4-5-20251001` to `claude-haiku-4-5@20251001`. These rules cover migrating from Claude Models on Google Cloud (Anthropic managed) to Claude Models on Google Cloud (Google managed).